**Claude Code has both `enableWorkflows` and `disableWorkflows`. Aren't they just opposites of the same switch? Which should I use?**

They serve different audiences. `enableWorkflows` is the personal control: set it to `true` or `false` to turn dynamic workflows on or off for yourself. The **Dynamic workflows** toggle in `/config` writes that key to your user settings.

`disableWorkflows` is the control for groups. Setting it to `true` turns dynamic workflows and the bundled workflow commands off for everyone the settings reach, which is how an organization blocks them through managed settings.

The two aren't symmetric either: a `disableWorkflows: true` from any source wins, and `enableWorkflows: true` cannot undo it.